A lobby screen at a coworking operator's headquarters shows a live count of Claude chats that staff started today. Its developer holds a Console Admin API key (`sk-ant-admin01-...`), calls a chats endpoint of Claude's Compliance API to do the counting, and gets a 403 for lacking `read:compliance_user_data`.

The fix depends on what the screen needs. Reading user data such as chats or messages takes a Compliance Access Key created in claude.ai with `read:compliance_user_data` selected.

A counter needs only events, so the Activity Feed fits. The developer points the Admin API key at `GET /v1/compliance/activities` and passes the activity type `claude_chat_created` in the `activity_types[]` filter. The feed accepts `read:compliance_activities`, which an Admin API key does not carry if it was created while the Compliance API was not enabled for the organization.